The Messages API changes in Claude API version `2026-10-21` came down to three new causes of a 400 error:

* The request sends `temperature`, `top_p`, or `top_k`. These parameters were removed, on every model.
* A `document` block sits directly in an `assistant` message.
* A `user` message contains a `text` block whose `citations` array is non-empty, whether that block is placed directly in the message or inside a `search_result` block.

The version is selected with the header `anthropic-version: 2026-10-21`.